**How often `ccr_agent_proxy_anthropic_oidc_token_exchanged` is recorded**

The Compliance API activity `ccr_agent_proxy_anthropic_oidc_token_exchanged` (from `GET /v1/compliance/activities`) is written once per exchange call, meaning each time the Claude Code agent proxy trades a minted identity token for short-lived cloud credentials. It is not a per-request log. When the proxy serves a request from its exchanged-credential cache, no second exchange happens and no event of this type appears. Detail about the individual requests the credentials were injected into is available in the agent proxy network events.